At a shipyard, a developer wants Claude to reconcile part numbers across every maintenance manual for a fleet of ferries. The manuals together hold more text than a model can take in at once, so her script keeps dropping whole volumes.

Work that exceeds one context window is the case for the orchestrator strategy on the Claude Platform. She splits the work into parts, for example one vessel's manuals per part, and hands those parts to lower-cost models.

The orchestrator is one of two shapes in which Anthropic measured a second model; the other is an advisor, meant for a lower-cost model that stalls only on hard decisions. Both multimodel levers are narrower than prompt caching, which was usually the largest lever in Anthropic's measurements. She therefore turns on caching first and reserves the orchestrator for jobs that are too large for one window.